Appending a new message or tool result in Claude Code leaves the earlier layers of the request, the system prompt and the project context, cached. Altering the front of the request is costlier, since everything that follows no longer sits behind the same beginning, or prefix, and nothing matches. That is why a system prompt change wipes out all prompt cache hits while conversation additions do not.